A site coordinator on a drug trial sees that her protocol describes harmful events in different words from the federal rule. She asks which wording decides what has to be reported.

If the study is performed under an Investigational New Drug (IND) application, the federal wording decides. The NIH/FDA protocol template in the clinical-trial-protocol skill, in Anthropic's anthropics/healthcare GitHub repository, states that FDA regulations require reporting based on the definition in 21 CFR 312.32(a), regardless of the definition used in the protocol. It makes the point twice: in Section 8.3.1 for adverse events (AEs) and in Section 8.3.2 for serious adverse events (SAEs). A protocol may adopt another AE definition, such as the ICH GCP (Good Clinical Practice) one, but that choice does not change the reporting basis. For reporting, the coordinator checks events against 21 CFR 312.32(a).